**We're switching from the Google managed Claude offering to the Anthropic managed one on Google Cloud. Can our Opus 4.5 model string stay the same?**

One character has to change. Claude Models on Google Cloud comes in two offerings, and each joins the date to the Claude Opus 4.5 name in its own way:

```text
Google managed:    claude-opus-4-5@20251101
Anthropic managed: claude-opus-4-5-20251101
```

Your current string has an at sign before `20251101`; the Anthropic managed offering puts a hyphen there. The hyphenated form is identical to the Claude API model ID. Since you're editing configuration anyway, note that Claude Opus 4.5 is deprecated and retires on January 22, 2027, and that Claude Opus 5.6 is the recommended replacement.